**Both messages have the user role, yet one hits the prompt cache and the other misses. What is Claude Haiku 4.5 distinguishing?**

The difference is whether the message is a tool result. Claude Haiku 4.5 keeps only the thinking of the turn in progress by default. Returning a `tool_result` leaves that turn's thinking blocks in place; they use the context window and are billed as input.

Any other user message, such as a typed follow-up question, removes the earlier thinking blocks. The Claude API handles the request as if they were never there, and the prompt cache misses from the first one removed. Claude Sonnet 4.5, Claude Opus 4.1, Claude Opus 4 and Claude Sonnet 4 draw the same line on platforms that still serve them.